Downloading the content of a specific skill version is done with `GET /v1/skills/{skill_id}/versions/{version}/content`, and that call is unavailable to developers running Claude on Microsoft Foundry. Deployment type matters there too, since only a Hosted on Anthropic deployment can use Skills. These two conditions define how Agent Skills, otherwise stable on the platform, are supported on Foundry.